**I wanted a presentation, but Claude gave me a canvas of artboards and there's no Present button anywhere. Isn't Claude Design supposed to do decks?**

What you have is a design, and a deck is a different kind of artifact, called Claude Slides. Claude Design lays out screens on artboards for prototypes and mockups, which explains the missing Present button.

You don't have to start a new chat. Ask Claude for slides or a deck, and it can convert the design into one within the conversation you already have open. A request such as "Turn this design into a slide deck" names the format you want. The Claude Academy tutorial "Making slides and presentations with Claude" covers decks.